Two assumptions about records of Anthropic employee access can be wrong. The first is that a related organization's customer-managed encryption key (CMEK) switched the records on for everyone under the shared parent organization; attaching a key has no such effect on the other organizations. The second is that a key attached earlier proves the records are on; they might not be. For that second case, contacting the Anthropic account representative is the way to learn whether Access Transparency is on.